Shipping agent know-how in the same commits as application code takes three things in Claude Managed Agents (beta): one directory per skill, a `SKILL.md` inside it written like an uploaded custom skill, and a cloud sandbox session that mounts the GitHub repository. Self-hosted sandboxes are excluded because they do not support the mounting resource, `github_repository`. Trust matters as well, since whatever the files say becomes agent instructions at session start with nobody reviewing it. The location that makes a skill discoverable is `.claude/skills/<skill-name>/SKILL.md` at the root of the repository.